A group-level override, available for organization plugins on Claude Enterprise plans, replaces a plugin's org-wide installation preference for members of that group. Without an override, every group inherits the org-wide setting (Installed by default, Available to install, Required or Not available). Settings resolve in this order: the group setting first, then the org-wide setting, then the marketplace default.